**What a given Git version supports on a self-hosted runner host**

Git 2.24 is enough for a Claude Code self-hosted runner whose operator manages git identity and uses none of three version-dependent flags. From 2.29, sessions can resume from branches pushed by `--push-outcome-on-release`. At 2.32, the host meets the floor for `--use-anthropic-git-proxy`, and at 2.34 it supports the SSH commit signing set up by `--configure-git`. With a self-hosted Agent Proxy in front of the runner, also confirm the git version in the runner requirements for that setup. Self-hosted environments are a public beta for Team and Enterprise plans.